Lucia has drafted an all-staff email telling her nonprofit's caseworkers that a new scheduling tool is available in Claude Desktop. Before sending it, she looks through the admin pages for a button that checks whether the login works, and finds none.

The Enterprise Admin Console has no connection test for MCP servers. An administrator who adds a managed MCP server, a server provided to the organization's Claude Desktop users, should test it personally before announcing it. Lucia signs in to Claude Desktop as a member of the organization and then signs in to the server itself through the browser, as any user would. If the **OAuth** setting she chose doesn't match the server, the sign-in fails, and she can correct the setting on the **Connectors** page under **Desktop 3P** before the email goes out.